A site reliability engineer inherits a colleague's Claude Code setup and wants to see what has been configured to run on each event. He remembers drilling through several screens just to look at one entry, and he has a dozen to review.

The command is `/hooks`, and Claude Code 2.1.286 shortened the path:

```
/hooks
```

It now opens on one list of the configured hooks, grouped by event. Viewing a hook takes one Enter instead of the three it took before. Because the grouping is by event, he can see on the opening screen which hooks belong to which event, then press Enter on the one he wants to inspect.

The same release changed some wording as well: the closing line of a hook's detail screen now says "this hook" instead of "it".